**What goes into a style instruction for Claude Fable 5's final summaries?**

*Should I just ban shorthand everywhere and ask for shorter output?*

Neither. A communication-style addendum (prompt text on how to write for the user) for Claude Fable 5 leaves terse shorthand acceptable between tool calls and targets the final summary. That message should re-ground a reader who watched none of the work: the outcome, then the one or two things needed from them, plus supporting detail. Its closing paragraph reads:

```text
When you write the summary at the end, drop the working shorthand. Write complete sentences. Spell out terms. Don't use arrow chains, hyphen-stacked compounds, or labels you made up earlier. When you mention files, commits, flags, or other identifiers, give each one its own plain-language clause. Open with the outcome: one sentence on what happened or what you found. Then the supporting detail. If you have to choose between short and clear, choose clear.
```

Clarity takes priority over brevity there.